Priya runs a two-person studio that makes scheduling software in C#. She already uses Claude Code and wonders whether there is an add-on that gives it code intelligence for her language.

The Claude plugin marketplace on claude.com lists one called C# LSP, found under the identifier csharp-lsp. It is described there as a "C# language server for code intelligence." A language server is a separate program that analyzes code in one language and supplies features such as completions and diagnostics to the tool a developer works in. The C# LSP plugin integrates such a server into Claude Code, which provides rich code intelligence for C# projects. To use it, Priya installs the plugin together with the csharp-ls language server and then opens her C# project.